**Q: How does the SDK know which AWS region to use for Claude in Amazon Bedrock? My shell only has `AWS_DEFAULT_REGION` set.**

For the `bedrock-mantle` endpoint, you have two direct ways to choose a region: hand it to the client at creation, or set the `AWS_REGION` environment variable. In the Python SDK, passing it looks like this:

```python
from anthropic import AnthropicBedrockMantle

client = AnthropicBedrockMantle(aws_region="us-east-1")
```

When you do neither, all the SDKs other than Java try `AWS_DEFAULT_REGION`, so your current setup is covered by that fallback. Java is the exception: it consults the environment only through `BedrockMantleBackend.fromEnv()`, which relies on the default AWS Region provider chain.